Puzzle designers at an escape-room chain keep receiving half-built room outlines. Their drafting tool hangs up the first time the agent reports that it has paused, on the theory that a pause means the work is complete.

In a Claude Managed Agents event stream, `session.status_idle` does not carry that meaning alone. A session goes idle transiently, for example between parallel tool executions, while it waits for a `user.tool_confirmation` (the client's allow or deny on a tool call), or while it waits for a `user.custom_tool_result` (the output of a tool that the client runs).

The event's `stop_reason.type` settles the question. With `requires_action`, the agent is waiting on the client, which should respond and keep reading. With `end_turn`, `retries_exhausted` or `budget_reached`, the client breaks, unless for `budget_reached` it intends to change or remove the budget. It also breaks on `session.status_terminated`.